**Q: Our Claude Code self-hosted environment already has runners busy with sessions. Will adding the Agent Proxy disturb them?**

Yes, twice. When an environment already has running runners, adding the self-hosted Agent Proxy (public beta) means replacing them two times: once before you issue the environment's first Agent Proxy key, and again when you switch the runners to the egress rule, which limits their outbound access to the proxy apart from its exceptions. Each replacement interrupts the sessions on those runners, and interrupted sessions can lose work that hasn't been pushed. Account for unpushed work when you schedule both replacements.

For a new self-hosted environment, the instruction is simpler: start its runners after the proxy.